To keep a Zoom Video SDK product aligned across Android, iOS, macOS, and Unity, a team can begin with one standard contract for the backend token service. Next, it makes the session state machine match on each platform. Third, every platform release is locked to a version, and compatibility checks run ahead of rollout. Finally, each platform keeps its own fallback plan in case an API is renamed or deprecated. These four steps form the recommended delivery model in "Native Video SDK Multi-Platform Delivery", a use-case guide in the Zoom plugin for Claude.